**Overnight, our Claude Fable 5.2 agent queued up simple questions for other teams and never sent them. Nobody was online. Why would it sit on those?**

Look at the approval rules in your system prompt, especially broadly worded ones. Anthropic saw this pattern in simulated tasks where nobody was available to approve. A rule listing "sending messages to people outside this conversation" among steps needing approval led Claude Fable 5.2 to hold back about half of its routine requests to colleagues and other teams. Rewrite the rule so it names the particular actions you want double-checked instead of a wide category. Make that edit in new conversations only, because resuming a stored conversation after changing `system` can fail the prefix check on Claude Fable 5.2 and return a 400 error.